The network fence of Anthropic Sandbox Runtime (srt) on Windows is the set of Windows Filtering Platform filters around the `srt-sandbox` account. Under it, a connection the sandboxed process makes itself reaches the internet only through the JS HTTP/SOCKS5 proxies listening in the proxy port range. A process that strips its proxy environment and connects directly is blocked at the kernel. The fence blocks the identities it can name and lets everything else through, leaving two gaps for tokens a sandboxed process can put on a thread, beside the traffic that system services carry.